Lucía manages a boutique hotel whose email template already looks right. The words are the problem: the subject lines feel flat, and the body text doesn't sound like the hotel.

Since the layout can stay, the fitting choice is `write-email-copy` from the Email Design & Copy - Automations.app plugin for Claude. This skill writes or rewrites email subject lines, preheaders (the preview text shown with a subject), headlines, body copy and calls to action. It does so in the language and tone of a supplied brand, so Lucía would supply the hotel's brand for the text to follow. Copy-only work and editorial polish are among the cases it is meant for, and her request, better wording inside an unchanged design, is both.